**Changing the advisor mid-conversation without a 400**

Sometimes an ongoing Claude API conversation has to lose its advisor tool (beta `advisor-tool-2026-03-01`) or get a new advisor `model` or `caching` value. Doing so invalidates earlier thinking blocks, which the history-editing check rejects with a 400 where enforced: on all accounts for Claude Opus 5.6, Claude Sonnet 5.6, Claude Fable 5.2 and Claude Mythos 5.2. To get through, enable beta `thinking-binding-controls-2026-08-01` and set `thinking.block_binding.prefix_mismatch_behavior` to `"drop_block"`. Setting it once is not enough; each subsequent request needs it too.